"Remote Control requires feature-flag evaluation" is the Claude Code error shown when an environment variable that turns off feature-flag evaluation is set. Remote Control is the feature that links claude.ai/code or the Claude mobile app to a session on your own machine. The full message names the variable that Claude Code found, and the right fix depends on which one it is. Versions before 2.1.154 word it differently: the same configuration there produces "Remote Control is not yet enabled for your account".